**Case bucket layout for Enterprise Frontier Safeguards: who needs what?**

*Setting up roles on our Case bucket. Which folders exist, and can everyone share one role?*

For Enterprise Frontier Safeguards (beta), the Case bucket on Amazon S3 has four prefixes:

- `review-cases/` holds one file per Safety Case (a request to investigate messages). Triage staff and reviewers read it.
- `review-notices/` holds one file for each Safety Notice that Anthropic writes as a file. Triage staff and reviewers read it too.
- `transcripts/flagged/` holds a Transcript of each message in a Safety Case. Reviewers read it.
- `review-responses/` holds your response file for each case. Reviewers write to it.

Anthropic recommends splitting access by prefix instead of sharing one role. That way the people who triage alerts don't see prompts and responses, which live in the Transcripts.